**List of platforms with no model restriction on token counting?**

*Just need the names for a slide.*

For the Messages API, token counting (estimating a message's input tokens before it is sent to Claude) works with all models on these six platforms:

1. Claude API
2. Amazon Bedrock
3. Claude Platform on AWS
4. Claude Models on Google Cloud (Anthropic managed)
5. Claude Models on Google Cloud (Google managed)
6. Microsoft Foundry

Keep Amazon Bedrock (bedrock-runtime) off that slide or give it a footnote. It is a separate entry, limited to Claude Opus 4.6, Claude Opus 4.5, Claude Sonnet 4.6 and Claude Haiku 4.5 through Amazon Bedrock's `CountTokens` API. The list also says nothing about Managed Agents, where token counting is not available.